**Q: Where does the initiating-coverage company research workflow begin, and in what order does it gather material?**

Step 1, Initial Data Collection, opens Task 1 (Company Research) of the initiating-coverage skill in the equity-research plugin of Anthropic's anthropics/financial-services repository. It starts on the company website, reading the About and product pages, identifying customer case studies and noting key metrics. If the company is public, it then downloads the latest 10-K from SEC EDGAR, the most recent 10-Q and the latest DEF 14A proxy statement, noting filing dates. Third come earnings materials: the latest earnings transcript, the most recent investor presentation and press releases from the last 12 months. It closes by documenting basic facts, namely founding date and story, headquarters location, employee count, products or services, and key customers.